Searching the registry for a separate provisioning image got the developer of a campground reservation tool nowhere. She had assumed that the one-time installer and the long-running proxy must be two different downloads.

In the programmatic-access compose file for MCP tunnels on Claude Platform (research preview), they are one image. The `setup` and `mcp-proxy` services both use `us-docker.pkg.dev/anthropic-public-registry/images/mcp-proxy`, pinned to the same SHA-256 digest. Three settings set `setup` apart: its own entrypoint, a `./data:/data` mount without `:ro`, and a compose profile.

```yaml
setup:
  image: us-docker.pkg.dev/anthropic-public-registry/images/mcp-proxy@sha256:d243d30642d39857a0579e465cb3b9bf3ae7c1141e83143bb6856777a31467a5
  entrypoint: ["/setup"]
  volumes:
    - ./data:/data
  profiles: ["setup"]
```

This excerpt leaves out the command, environment and hardening settings. The `mcp-proxy` service mounts the same folder as `./data:/data:ro`. She runs provisioning with `docker compose run --rm setup`.